**I'm new to MCP servers. What's the smallest example of asking the user for one piece of text, like a GitHub username?**

Use form mode elicitation, the Model Context Protocol (MCP) feature that collects structured data through the client. Under specification version 2026-07-28, your server places this request inside `InputRequiredResult.inputRequests`:

```json
{
  "method": "elicitation/create",
  "params": {
    "mode": "form",
    "message": "Please provide your GitHub username",
    "requestedSchema": {
      "type": "object",
      "properties": {
        "name": {
          "type": "string"
        }
      },
      "required": ["name"]
    }
  }
}
```

The `message` tells the user why input is needed, and `requestedSchema` describes one required string called `name`. If the user submits "octocat", the client returns this inside `inputResponses` on the retried request:

```json
{
  "action": "accept",
  "content": {
    "name": "octocat"
  }
}
```

A username can be requested this way, but servers must not use form mode for passwords, API keys, access tokens or payment credentials.